**The spec for the REST API at registry.modelcontextprotocol.io**

Downloading `https://registry.modelcontextprotocol.io/openapi.yaml` gives the OpenAPI description of the REST API that the Model Context Protocol (MCP) Registry, still in preview, serves at `https://registry.modelcontextprotocol.io`. That REST API covers everything in the MCP Registry API (the spec-defined API that third-party registries provide) and is a superset of it. Its name is the Official MCP Registry API.